**Q: I'm new to the Anthropic Python SDK. Which release brought in Claude Opus 5.6 and Claude Sonnet 5.6, and did anything else come with it?**

Version 2.24.0 of the Anthropic Python SDK, released on 2026-12-21, added the two models under the identifiers `claude-opus-5-6` and `claude-sonnet-5-6`.

Several other additions came in that release. It added the `schema_enforcement_failed` stop reason, thinking titles as a beta feature, and support for Academy enrollments. On the client side, the Google Cloud client began to accept `webhook_key`. Of these additions, thinking titles was the one marked as beta.